When a Claude API key is not scoped to a single workspace, the TypeScript client states which workspace it means. The developer does this while constructing the client, by placing the workspace id (of the form `wrkspc_...`) among the client's default headers. The constructor option is `defaultHeaders`, and the header inside it is `anthropic-workspace-id`.

```typescript
import Anthropic from "@anthropic-ai/sdk";

// Key not scoped to one workspace
const client = new Anthropic({ defaultHeaders: { "anthropic-workspace-id": "wrkspc_..." } });
```